**For Claude Desktop Code sessions over SSH, where on the host do the AWS files come from? I left the profile name blank and figured it falls back to `default` in `~/.aws`.**

It doesn't fall back there. In Claude Desktop on 3P with Amazon Bedrock, `inferenceBedrockAwsDir` names the folder with the AWS config and credentials files, and Code sessions over SSH read those files from the same folder under the user's home folder on the host.

A launcher is needed in two cases. The first is when that folder is not inside the home folder on the local computer. The second is yours: with `inferenceBedrockProfile` unset, the `default` profile is used, but never from `~/.aws`, so there the session needs a launcher too.